**Questions and answers on the layouts and tool names of the SAP Fiori MCP Server**

*Which layouts does the connector cover?*
According to its Claude marketplace listing, the SAP Fiori MCP Server "Supports List Report, Object Page, and Flexible Column layouts." A developer whose SAP Fiori elements application uses one of those three layouts is working with a layout that the connector names as supported.

*Is it only for new applications?*
No. The connector is described as a way to both generate and adapt SAP Fiori elements applications, and the work is done with AI coding assistants.

*How many tools does it provide, and how do the names group by verb?*
It provides nine tools, meaning nine named operations. Three names start with `list`: `list_fiori_apps`, `list_sap_systems` and `list_functionality`. Two start with `generate`: `generate_fiori_app_odata` and `generate_fiori_app_cap`. The other four each have a verb of their own, namely `search_docs`, `download_odata_service_metadata`, `get_functionality_details` and `execute_functionality`.

*Which tool names contain `odata`?*
Two of the nine do. One is `download_odata_service_metadata` and the other is `generate_fiori_app_odata`.

*Which tool names contain `fiori`?*
Three do: `list_fiori_apps`, `generate_fiori_app_odata` and `generate_fiori_app_cap`.

*Where is the connector found?*
The SAP Fiori MCP Server is listed in the Claude marketplace on claude.com, where its page shows the description, an "Add to Claude" link and the list of tools.